Recording Claude Code hook events in a database takes one `psql` call. After `input=$(cat)` has stored the hook's input, an INSERT places the literal 'PreToolUse' in the `event` column and the unprocessed input in the `data` column of `hook_logs`, using the connection given by `$DATABASE_URL`:

```bash
psql "$DATABASE_URL" -c "INSERT INTO hook_logs (event, data) VALUES ('PreToolUse', '$input')" \
  2>/dev/null

exit 0
```

Errors are sent to `/dev/null` and the exit code is 0. The plugin-dev plugin's hook-development skill presents this as the Database Logging pattern in `references/advanced.md`.